Kwame's nightly job walks through a list of Artifact IDs and retries every failure once per second. Some IDs keep failing all night, while others succeed a little later.

The Compliance API's Download Code Artifact Content endpoint (`GET /v1/compliance/apps/code/artifacts/{artifact_id}/content`) separates these cases by status code. A `404` means the Artifact doesn't exist or the API key cannot read it. Both causes share that status, so Kwame should check the ID as well as the access of the key he is using.

A `503` means the content can't be produced right now. In that case his job should wait the number of seconds given in the `Retry-After` header before trying again. When `Retry-After` is absent, it should retry with backoff, leaving longer gaps between attempts, in place of the fixed one-second loop.